Going from initial testing to scheduled release and post-deployment review agents took a matter of days for one early access customer of Claude Managed Agents for Amazon Bedrock, by its own account. That customer was Ripple. It described the work as part of bringing AI agents into its engineering workflows to speed up software development without giving up control over security and approvals.